**Does Unreal gameplay code call the Zoom Meeting SDK core directly? I assumed my UI talks straight to the native SDK.**

Not in the reference flow given by the partner-built Zoom plugin for Claude (anthropics/knowledge-work-plugins). For a Zoom Meeting SDK integration in Unreal, a wrapper sits between your code and the SDK core. The order is:

```text
Unreal Gameplay/UI -> Unreal Wrapper -> Meeting SDK Core -> Zoom services
```

Calls start in Unreal Gameplay/UI and pass to the Unreal Wrapper, the layer that adapts methods for Blueprint and C++. From there they go to the Meeting SDK Core, which defines native behavior, and finally reach Zoom services.